**`document` blocks don't take `transformations`**

The `document` block in the Claude Messages API does not accept `transformations`, the field that can turn image resizing into an error. PDF pages are rasterized, meaning converted to images, on the server, and the caller has no control over the resulting dimensions. One related case does work: an image block placed inside a document's content accepts the field just like any other image block, including `"transformations": {"oversized_image": "error"}`.